Three paths lead to `resolved`, the final incident state in the oncall-kit, and each needs a human: confirming that a `mitigated` incident is done, closing an `active` incident, or closing a `stale` one. Humans also start an incident as `active` by declaring it, revive a `stale` incident by posting an update, and move it to `mitigated` by shipping a fix. A returning symptom sends a `mitigated` incident back to `active`. These transitions are drawn in the state diagram in Anthropic's `ONBOARD.md`.